Each assistant turn that you send back to the Claude API must match the response it came from, `redacted_thinking` blocks included. Removing one thinking block out of a run, swapping two of them, or changing the text of one breaks that rule, whether the turn is the newest or an older one. The API answers with a 400 `invalid_request_error` whose message says that "`thinking` or `redacted_thinking` blocks in the latest assistant message cannot be modified."